To tell whether a client has discovered Zoom's MCP (Model Context Protocol) server, look for `get_recording_resource`, `get_meeting_assets`, `search_meetings` and `recordings_list` among its visible tools. Some clients allow raw protocol inspection, and where that is available, `tools/list` is the authoritative way to discover the tools. Both checks come from the discovery step of the quick start in the Zoom plugin's `zoom-mcp` skill.